A `404` while setting who can use a plugin in Claude Enterprise can come from either part of the address. The plugin may be member-owned, in which case it has shares rather than settings. Or the group may be one that does not appear for the organization in `GET /v1/organizations/rbac_groups`, a call that needs `read:rbac_groups`. A `400` points to a `{target}` that is neither `organization` nor an ID beginning with `rbac_group_`. These responses belong to the installation-settings endpoints of the Plugins API.